**Q: We want our own decision docs to line up with what Claude produces through the Engineering plugin's `/architecture` skill. How is the body laid out, and in what order?**

After the title, status, date and deciders, the Architecture Decision Record (ADR) template in Anthropic's Engineering plugin (anthropics/knowledge-work-plugins) runs through six sections in this order:

1. **Context**: the situation and the forces at play.
2. **Decision**: the change being proposed.
3. **Options Considered**: each option, assessed in the same format.
4. **Trade-off Analysis**: the key trade-offs between options, with clear reasoning.
5. **Consequences**: what gets easier, what gets harder, and what to revisit.
6. **Action Items**: a numbered checklist of implementation steps and follow-ups.

The proposed decision therefore appears second, ahead of the comparison of options.